"Inside Claude for Financial Advisors" is an on-demand webinar from Anthropic. It walks through how Claude for Financial Advisors works and how an advisory firm can get started with it. The featured speakers all come from Anthropic: Belinda Neal, Managing Director for Financial Services; Peter Nolan, Head of Asset & Wealth Management; and Drew Parker, Financial Services Lead.